**Q: Our auditors want a cost basis reconciliation for the period. I believe TRES Finance's Cost Basis Roll Forward is the one to hand over, not Asset Roll Forward. Correct?**

Correct. The catalog in the `tres-report-advisor` skill of the TRES Finance plugin for Claude Code calls Cost Basis Roll Forward "The auditor-ready cost basis reconciliation report." It bridges opening to closing cost basis, and its listed uses are period-end cost basis close, reconciling realized gains to P&L, auditor deliverables (summary plus breakdown) and unrealized gains tracking. Asset Roll Forward is described there as the quantity-only version, so Cost Basis Roll Forward is the one that adds cost basis.